Aiko is a brand designer comparing corner roundness on buttons. In a tool she used before, she had to change a value, press a button to confirm it, and only then see the result. She wants the picture to follow her hand as she makes each change.

The playground skill in Anthropic's claude-plugins-official repository makes that a core requirement. A playground is a single HTML file with controls, a preview and a prompt to copy back into Claude, and its preview must be live. It updates instantly on every control change, and there is no "Apply" button. The skill lists a preview that doesn't update instantly as a common mistake, and its fix is that every control change must trigger an immediate re-render. In its code pattern, each control calls `updateAll()` on change, which redraws the visual.